Requests for the Activity Feed from a Claude Models on Google Cloud (Anthropic managed) organization use Google Cloud credentials, with no Compliance Access Key or Admin API key involved. They go to `/v1/compliance/activities`, added to the base URL without the workspace. Before sending them, enable the Compliance API: enter the Claude Console by way of the Google Cloud console and switch on **Compliance API** on the Compliance page. The IAM role needed for that step is `roles/claude.admin`.